**Exact response to let an Inference hooks request through?**

Return HTTP 200 with `Content-Type: application/json` and this body:

```json
{"action": "allow"}
```

That is the allow verdict from your AI security server, the HTTPS service that Anthropic calls for each governed request in a Claude Enterprise organization. Sending it unconditionally gives you the smallest integration that works, which is useful for a first round trip. Such a server accepts everything that reaches it, though, and that includes requests with no signature at all. Add signature verification before you enforce.